**Does `FIRST_COMPLETED` mean I always get exactly one result back?**

*I'm calling `take_finished(seconds)` from Anthropic's Python async tool loop example for Claude and reading `results[0]`. Safe?*

Not safe. `FIRST_COMPLETED` only decides when the waiting ends. The helper starts like this, where `running` maps each `tool_use_id` to its future:

```python
futures.wait(running.values(), timeout=seconds, return_when=futures.FIRST_COMPLETED)
results: list[ToolResultBlockParam] = []
for tool_use_id, future in list(running.items()):
    if not future.done():
        continue
```

It blocks for at most `seconds`, or until one running call completes. Afterward it checks every running call, skips the unfinished ones and builds a final result for each finished one. Two test runs that are both done yield two results. If the timeout passes with nothing finished, the list is empty and `results[0]` fails.